Shop owners using a knitting-pattern marketplace get an assistant that reads yarn suppliers' sites. One supplier shared only a numeric server address, the developer put it first in the approved list, and now starting a session fails.

Claude Managed Agents validates the `allowed_domains` and `blocked_domains` lists on its web tools, `web_search` and `web_fetch`. An invalid list produces a 400 `invalid_request_error`. The check runs when an agent is created or updated, and when a session create or update request supplies `tools`.

The message names the list and the zero-based position of the bad entry:

```
allowed_domains.0: IP addresses are not supported...
```

Index `0` means the first item in `allowed_domains`. IP addresses are rejected in any form, so the developer replaces that entry with the supplier's plain hostname, written like `example.com`, with no scheme, port or wildcard.